Suppose a weather tool for the Claude API, `get_weather`, needs a location supplied as a string. You tell Claude this by defining `location` under `properties` with the type `"string"`, adding its name to the `required` list, and marking the enclosing schema as `"type": "object"`. The field of the tool specification that carries this structure is `input_schema`:

```python
{
    "name": "get_weather",
    "description": "...",
    "input_schema": {
        "type": "object",
        "properties": {
            "location": {"type": "string", "description": "..."}
        },
        "required": ["location"]
    }
}
```